# Scenario: a fresh AWS account and its first EFS bucket

Dana opens a new account through **Sign up for AWS (new)** to host customer-owned storage for Enterprise Frontier Safeguards (EFS, in beta) on Amazon S3. She needs a bucket, a KMS key and IAM roles. She chooses CloudFormation, where, as with Terraform, one setup file creates all three; her own scripts would have meant building each separately.

First comes a policy question. An exception for Anthropic's AWS account is required only when a resource control policy (RCP) denies AWS STS actions to principals outside the AWS organization. In most accounts, the team running the organization's policies answers that, and "none" means skipping the change. Dana's answer is already yes: accounts created this way belong to an organization with AWS-managed policies, including `ManagedAccountResourceControlPolicy` and its statement `DenyAnyoneOutsideMyOrgAndAWS`. Before attempting a change, she reads AWS's "Managed policies for your organization" documentation.

The exception has this shape inside a Deny statement's condition:

```json
"StringNotEqualsIfExists": {
  "aws:PrincipalOrgID": "o-exampleorgid",
  "aws:PrincipalAccount": "804820989669"
}
```

A statement that already lists accounts under `aws:PrincipalAccount` gets the ID added to that list rather than a duplicate line. The result exempts all principals in Anthropic's account for everything the statement covers. A tighter version should suffice, yet Anthropic has only seen the account-wide one pass **Test setup**.

Without the exception, that Claude Console test would stop at the IAM roles with several failed checks. Such edits often sit with another team, so Dana raises it before deploying anything.